# How Claude Code limits the number and depth of its agents

Claude Code, Anthropic's agentic coding tool for the terminal, can hand work to subagents, which are additional agents spawned during a session. Releases 2.1.217 through 2.1.219 set several defaults that shape how much of this delegated work happens.

**Breadth.** Version 2.1.217 capped the number of subagents that run at the same time, with a default of 20. The stated purpose was to stop one message from fanning out an unbounded number of background agents. The environment variable `CLAUDE_CODE_MAX_CONCURRENT_SUBAGENTS` overrides the cap.

**Depth.** A nested subagent is one spawned by another subagent. In 2.1.217, subagents stopped spawning nested subagents by default, and `CLAUDE_CODE_MAX_SUBAGENT_SPAWN_DEPTH` was the way to allow deeper nesting. Version 2.1.219 changed the default again, raising the depth from 1 to 3. Setting `CLAUDE_CODE_MAX_SUBAGENT_SPAWN_DEPTH=1` turns nesting off.

**Workflow size.** Dynamic workflows follow a size guideline, which is advisory. In 2.1.219 the default became the medium guideline, which aims for fewer than 15 agents. A user can choose a different size, or unrestricted, through the Dynamic workflow size row in `/config`. The same release introduced the `workflowSizeGuideline` settings key, so the guideline can come from any settings file. While a settings file sets it, the `/config` row is hidden.

**Background execution.** Version 2.1.218 made skills declared with `context: fork` run in the background by default. An individual skill opts out with `background: false`.

The three numbers measure different things: 20 is the default cap on concurrently running subagents, 3 is the default nesting depth set in 2.1.219, and fewer than 15 agents is the aim of the medium workflow guideline.